**Worked example: an order lookup across two requests with programmatic tool calling in Go**

A shop assistant built on the Claude API with the Go SDK has one custom tool, `lookup_order`. It uses programmatic tool calling, in which a custom tool names code execution as an allowed caller.

*Request one* declares two tools: code execution, and the lookup with its caller list and a sample input.

```go
Tools: []anthropic.ToolUnionParam{
    {OfCodeExecutionTool20260120: &anthropic.CodeExecutionTool20260120Param{}},
    {OfTool: &anthropic.ToolParam{
        Name:           "lookup_order",
        Description:    anthropic.String("Look up an order by id. Returns it as JSON."),
        InputSchema:    anthropic.ToolInputSchemaParam{Properties: map[string]any{"order_id": map[string]any{"type": "string"}}, Required: []string{"order_id"}},
        AllowedCallers: []string{"code_execution_20260120"},
        InputExamples:  []map[string]any{{"order_id": "A-1001"}},
    }},
},
```

The schema says that `order_id` is a required string, and the input example supplies `A-1001` as a concrete value for it.

*The response.* Suppose a call to `lookup_order` is pending. It shows up as a `ToolUseBlock`. The program fetches the order and keeps the container id from the response in a variable `id`.

*Request two* returns the order data and has two requirements. It passes the id back through the `OfString` member of the container union, since the API rejects a follow-up that omits it:

```go
Container: anthropic.MessageCreateParamsContainerUnion{OfString: anthropic.String(id)},
```

Its user message is also restricted to `tool_result` blocks. If the shopper has typed a new question in the meantime, that text cannot ride along in this message next to the order result.